Chefs using a restaurant ordering agent often reject a purchase for a specific reason, such as the wrong supplier. The app collects that reason in a text field, and the developer wants it to reach the agent together with the rejection.

Claude Managed Agents carries both in one event. A `user.tool_confirmation`, the client's answer to a tool call awaiting approval, has a `result` field that is either `'allow'` or `'deny'`. It also accepts an optional `deny_message`, which tells the model why the call was refused and is surfaced back to the agent. A TypeScript example:

```ts
await client.beta.sessions.events.send(session.id, {
  events: [{
    type: 'user.tool_confirmation',
    tool_use_id: event.id,
    result: 'deny',
    deny_message: 'We buy fish from the harbour supplier, not this one.',
  }],
})
```

`deny_message` goes only with `result: 'deny'`, so the app omits it when a chef approves.